Claude Code's first-run connectivity check, which probes `api.anthropic.com` and `platform.claude.com` before sign-in, travels through the same proxy configuration that API requests use. Each probe gets 10 seconds. If a probe that went through a proxy fails, the error names the environment variable that set the proxy up:

```text
Unable to connect to Anthropic services
Connection to api.anthropic.com timed out after 10 seconds
A proxy is configured via HTTPS_PROXY. Check that it allows connections to the host above.
```